Which `use` lines does Rust code need to start a Claude Managed Agents (beta) session with async tools and a spending cap? Five types are involved, split across two paths in the Anthropic Rust SDK. The request, budget and async tools types sit in the session resource's module, `anthropic::types::beta::sessions`. The currency type and the amount type, whose amount is a string of cents such as "500" for $5, are found in the parent module `anthropic::types::beta`.

```rust
use anthropic::types::beta::sessions::{
    BetaManagedAgentsBudget, BetaManagedAgentsSessionAsyncToolsParams, SessionCreateParams,
};
use anthropic::types::beta::{BetaCurrency, BetaMonetaryAmount};
```